**Choosing where telemetry from your Managed Agents server is sent**

You decide both whether a self-hosted Claude Managed Agents server produces telemetry and where that telemetry ends up. Nothing is traced or measured on a server that you haven't configured for it, and a configured server sends traces and metrics to no place other than the ones you named. The controls for this are the standard OpenTelemetry environment variables. For metrics, there is also the option of exposing them on a Prometheus endpoint.